**Progress updates and interleaved thinking are independent**

Progress updates, the notes that supported models such as Claude Opus 5.5 write between tool calls as `thinking` blocks (Claude API beta), have no dependency on interleaved thinking, a separate Claude thinking feature. They appear when interleaved thinking is in use and when it is not. The two are also not exclusive: one response can contain both, with an update sitting after any reasoning block and right before its tool call.